A high school biology teacher with a tight copying allowance asks how much paper a tiered lesson will take and whether she will have to juggle a separate plan for each group. For science lessons, the `k12-lesson-differentiation` skill included with Claude for Teachers sets both answers. The teacher document is one integrated differentiated lesson plan, organized by lesson phase, with a maximum of 5 pages. Each student worksheet has a maximum of 2 pages. The skill produces three worksheets, for Group A (below proficiency level), Group B (at level) and Group C (above level), and it never produces three separate per-level lesson plans. She can teach from the single plan instead of, or alongside, her original lesson. These limits appear in the skill's science reference in anthropics/k12-teacher-skills.